Installing Claude for Foundation Models, a beta Swift package that adds Claude to Apple's Foundation Models framework, starts with a dependency entry in `Package.swift`:

```swift
dependencies: [
  .package(url: "https://github.com/anthropics/ClaudeForFoundationModels.git", from: "0.1.0")
]
```

Xcode users can choose **File** > **Add Package Dependencies…** and enter the repository URL instead. Next, list `ClaudeForFoundationModels` among the target's dependencies, and import it together with Apple's framework:

```swift
import FoundationModels
import ClaudeForFoundationModels
```